Each on-call shift, Gabriel opens a dozen browser tabs to work out whether builds are healthy and what to fix first. An observability agent can draft that picture for him. The Claude Cookbook notebook published September 12, 2025 builds one from the Python Claude Agent SDK, the model `claude-opus-5-5` and the GitHub MCP (Model Context Protocol) server, which needs Docker and a GitHub token. Its example targets facebook/react, and the prompt sets the report's shape:

```python
prompt = """Analyze the CI health for facebook/react repository.
Examine the most recent runs of the 'CI' workflow and provide:
1. Current status and what triggered the run (push, PR, schedule, etc.)
2. If failing: identify the specific failing jobs/tests and assess severity
3. If passing: note any concerning patterns (long duration, flaky history)
4. Recommended actions with priority (critical/high/medium/low)
Provide a concise operational summary suitable for an on-call engineer.
Do not create issues or PRs - this is a read-only analysis."""
```

Gabriel substitutes his own repository and sends it with `await agent.query(prompt)`.